**Can Claude's thinking be copied into another conversation?**

Thinking can't move to a conversation with a different history on Claude API models with preserved thinking, including Claude Sonnet 5.6 and Claude Haiku 5.5. Use a summary as the starting point for such a conversation. When the new path shares the same earlier messages, leave them intact and state the new direction at the end: in the first user message you add or, where the model accepts system messages, in a system message following it. That second arrangement is a fork.